Who is in a session, and what role the current user holds, can be read from the client in the Zoom Video SDK for Web. Lookups of a single user by ID or of the session host can yield `undefined`, which applies to `getUser` and `getSessionHost`. The full list comes from `getAllUser`, the current user from `getCurrentUserInfo`, and session details from `getSessionInfo`. Three boolean checks, `isHost`, `isManager` and `isOriginalHost`, describe the current user. The Zoom plugin's reference groups these as the participant methods of `VideoClient`.

```typescript
const everyone = client.getAllUser();  // Participant[]
const host = client.getSessionHost();  // Participant | undefined
const amHost = client.isHost();        // boolean
```